**We run Managed Agents through Claude Platform on AWS. How does the request to delete a session resource look there, with AWS credentials?**

Send the DELETE to the regional `aws-external-anthropic` host and let curl sign it with SigV4, AWS's request signing:

```bash
curl https://aws-external-anthropic.$AWS_REGION.api.aws/v1/sessions/$SESSION_ID/resources/$RESOURCE_ID \
    -X DELETE \
    -H 'anthropic-version: 2026-10-21' \
    -H 'anthropic-beta: managed-agents-2026-04-01' \
    --aws-sigv4 "aws:amz:$AWS_REGION:aws-external-anthropic" \
    --user "$AWS_ACCESS_KEY_ID:$AWS_SECRET_ACCESS_KEY" \
    -H "x-amz-security-token: $AWS_SESSION_TOKEN" \
    -H "anthropic-workspace-id: $ANTHROPIC_AWS_WORKSPACE_ID"
```

This is the beta Delete Session Resource endpoint. The region appears twice, in the hostname and in the `--aws-sigv4` value. Your access key ID and secret go in `--user`, the session token goes in `x-amz-security-token`, and the workspace is named in `anthropic-workspace-id`.